# Comparison: which tools three Zapier for Home Services components name

Zapier for Home Services, a plugin in the Claude marketplace, centers on Jobber, Housecall Pro and ServiceTitan. The plugin as a whole also works through Zapier with JobNimbus, ServiceM8, Workiz, CompanyCam and QuickBooks Online, and with leads from Yelp, Angi, Thumbtack, CallRail and Facebook Lead Ads. Its individual components each name their own set of tools, and three of them show how those sets differ.

| Component | Works with | Named beyond Jobber, Housecall Pro and ServiceTitan |
|---|---|---|
| `appointment-reminders` | The schedule | ServiceM8, Workiz |
| `estimate-follow-up` | Unapproved quotes and estimates | JobNimbus, DripJobs, Roofr |
| `job-lookup` | Customers, jobs, quotes, estimates, invoices | JobNimbus, and other tools including ServiceM8, Workiz and AccuLynx |

The three also differ in what they produce. With `appointment-reminders`, the customer receives a text before the visit that states the arrival window and the technician, sent either once or every evening. In the case of `estimate-follow-up`, the output is a drafted text or email that chases a quote or estimate the customer hasn't approved. Records are the concern of `job-lookup`, which finds them and can then add notes or update status.

All three components name Jobber, Housecall Pro and ServiceTitan, and all three act through Zapier. JobNimbus appears for both `estimate-follow-up` and `job-lookup`, while ServiceM8 and Workiz appear for both `appointment-reminders` and `job-lookup`.